`memory_store` is one of the resource types that a Claude Managed Agents session lists in its `resources[]` array, next to `file` and `github_repository`. It attaches a memory store, a public beta collection of small text documents that persists across sessions. Unlike an attachment made later through `sessions.resources.add()`, which rejects this type, a `memory_store` entry is accepted only when the session is created. Attaching is a session call, so it uses the `managed-agents-2026-04-01` beta header.